Step 1 of the `restock` skill in Anthropic's Small Business plugin invokes the `inventory-planner` skill. The input is sales history and stock on hand from Shopify, Square, or NetSuite, or an uploaded CSV of both. The output is 7-day and 28-day sales velocity per item, conservative stockout dates, a sized 60-day reorder with dollar costs, and a separate slow-mover list. `inventory-planner` owns all of the math: the two velocity windows, the distortion handling, the lead-time comparison and the seasonality rule. `restock` tells Claude not to redo any of it.